On Amazon Bedrock, the schema enforcement failure of Claude Opus 5.6 and Claude Sonnet 5.6 (structured output that never matches its JSON schema) takes the form of a 400, or of an `error` event when streaming, in place of a 200 with `stop_reason: "schema_enforcement_failed"`. On a message thread, a stream that has already sent part of the tool call ends with that `error` event too. Nothing is wrong with the request. Discard the output and handle the failure exactly as the stop reason would be handled.